**Q: The `location` field in an Agent Skills catalog is optional, so I can always drop it to save tokens, right?**

Not always. In the catalog (the list of skills your agent shows the model), `location` is the path to a skill's `SKILL.md` file, and it does two jobs. It makes file-read activation possible, where the model loads the skill by opening that path with its file-read tool. It also gives the model a base path for resolving relative references in the skill body, such as `scripts/evaluate.py`.

You can leave `location` out only when your agent has a dedicated activation tool whose result includes the skill directory path. In every other setup, keep it in the catalog.